**Welcome note to a new teammate: where the Claude bash tool lives**

Hello,

Your first project touches the Claude bash tool, so here is the background I wish I had had.

Claude never executes a shell command itself with this tool. It returns a `tool_use` block naming the command, our code runs it, and we answer with a `tool_result` block. To turn it on, add this entry to the `tools` list of a Messages API request:

```json
{"type": "bash_20250124", "name": "bash"}
```

The applicable endpoint is `/v1/messages`, and every model supports the tool.

You will hear several platform names. The tool is available on all seven of these:

- Claude API
- Amazon Bedrock
- Amazon Bedrock (bedrock-runtime)
- Claude Platform on AWS
- Claude Models on Google Cloud (Anthropic managed)
- Claude Models on Google Cloud (Google managed)
- Microsoft Foundry

Its data handling status has three parts. It is classed as a client-side tool run in our own environment. It is HIPAA eligible. It is eligible for zero data retention, with restrictions that apply to Covered Models, so keep that qualifier whenever you repeat the status.

For coding work, plan on a second tool. The text editor tool lets Claude view and modify text files, and it complements bash well. Claude fixes a script through the editor, then asks through bash for the command that runs the script.

Since our application runs whatever Claude requests, keep your test shell in a container or virtual machine, under the least-privileged user that can do the work.

See you Monday.